**Looking for a dataset picker that isn't there**

The marketing team at a bike retailer has a new campaign dataset in BigQuery and wants Claude to read it. Hannah, the workspace admin, opens the Claude Tag settings to tick the new dataset, finds no such list, and wonders whether she must disconnect and start over.

She doesn't have to. The BigQuery connector in Claude Tag, where members mention `@Claude` in channels, has no dataset setting. What Claude can read is scoped on the Google Cloud side, through the role grants of the service account whose key the connector uses. To open up the campaign data, Hannah has **BigQuery Data Viewer** (`roles/bigquery.dataViewer`) granted to that service account on the new dataset. Narrowing access works the same way, by editing the dataset grants in Google Cloud. In both cases the connector needs no change.